**What has to go in an MCP decision write-up?**

A decision record in the Model Context Protocol (MCP) project names five things:

1. who decided
2. the context
3. the options considered
4. the rationale
5. the next steps

The record itself goes in a GitHub Discussion with the `notes` label, or on the pull request of the Specification Enhancement Proposal (SEP) in question. Two kinds of decision are recorded in an additional place. A change to the MCP specification is also recorded in the changelog, and a process change is also recorded in the MCP community pages.